**Backlog triage: four feature requests for an agent chat product**

A team's product streams replies from Claude Managed Agents (beta) with event deltas, the opt-in `event_start` and `event_delta` events that preview a response as the model generates it. Four requests came in, and each was checked against what previews can do.

| Request | Verdict | Reason |
| --- | --- | --- |
| Replay the typing animation for an old conversation | Not possible from the API | The two preview events exist only on the live stream. `GET /v1/sessions/{session_id}/events` never returns them, nor does any session thread's history, and missed deltas cannot be requested again. |
| Show tool output line by line as it is produced | Not possible with deltas | Tool use, tool results and MCP results are never previewed. |
| Show live text on a second stream connection to the same session | Feasible | The second connection must send `event_deltas[]` itself. |
| Show a subagent's text through the main connection | Needs another connection | Previews cover assistant text on the thread that the connection is reading. |

The third request is easy to get wrong. `event_deltas[]` belongs to a connection and is not a session setting, so the first connection's opt-in does nothing for later ones. A connection that omits the parameter still receives buffered events, such as the complete `agent.message`, but sees no `event_start` or `event_delta`.

For future triage, the team compares each request with the four limitations of previews: delivery is best effort because deltas may be shed under load, nothing is replayed after a reconnect, coverage is one thread's assistant text, and nothing is persisted. A request that depends on complete or stored text is built on buffered events instead.